An in-house lawyer is reviewing the free credits his company receives for scanning code. He wants to know whether they can be forfeited, whether the deal can change, and which text wins if two documents disagree.

Two texts govern the launch offer for Claude Security, which is in beta on Claude Enterprise plans. The offer provides up to $25,000 in promotional credits in each of two consecutive months, through December 31, 2026. Its terms appear in the Claude Help Center article "Use Claude Security". The Claude Promotional Credit Offer Terms, at https://www.anthropic.com/legal/promotion-credit-terms, also apply, including when credits can be forfeited and when the offer can change.

His first two questions are therefore answered in the Promotional Credit Offer Terms. For the third, where those terms differ from the Help Center article on this offer, the article controls.